**Q: Listing telemetry destinations on Google Cloud, Anthropic managed. URL and auth?**

On Google Cloud (Anthropic managed), List Telemetry Destinations goes through `claude.googleapis.com`, and the bearer token is a gcloud access token rather than an Anthropic API key:

```bash
curl https://claude.googleapis.com/v1/projects/$ANTHROPIC_GOOGLE_CLOUD_PROJECT/locations/global/claudeOrganization/invoke/v1/organizations/telemetry_destinations \
    -H 'anthropic-version: 2026-10-21' \
    -H "Authorization: Bearer $(gcloud auth application-default print-access-token)"
```

Set `$ANTHROPIC_GOOGLE_CLOUD_PROJECT` to your project. The URL uses the `global` location, then `claudeOrganization/invoke`, followed by the regular endpoint path `/v1/organizations/telemetry_destinations`. The command `gcloud auth application-default print-access-token` produces the token inline for the `Authorization` header. The call lists your organization's destinations, newest first.